`get_convex_scaling_guidance` is the scaling tool of the Convex connector for Claude, the connector that gives Claude access to official Convex guidance. Its guidance covers six topics: indexes, pagination, realtime queries, workflows, storage and multi-tenant architecture. What it returns is reference material, and it does not inspect customer databases to produce that advice.